A knitwear designer sends a preview of her new pattern to test knitters. She wants the PDF to have a password and to disallow printing and editing, and she wants to confirm afterward that the settings took hold. The pdf skill's REFERENCE.md in Anthropic's anthropics/skills repository shows both steps with qpdf, a command-line PDF tool.

It adds password protection with specific permissions like this:

```bash
qpdf --encrypt user_pass owner_pass 256 --print=none --modify=none -- input.pdf encrypted.pdf
```

After `--encrypt` come two passwords, shown as `user_pass` and `owner_pass`, and then the value `256`. The permissions follow, with `--print=none` and `--modify=none` setting printing and modification to none. A `--` then separates these options from the input file and the output file, `encrypted.pdf`.

To check the encryption status of the result, REFERENCE.md gives:

```bash
qpdf --show-encryption encrypted.pdf
```